An amendment might modify a clause that an earlier amendment had already deleted, or two amendments might contradict each other. A party's name might change with no formal assignment, or a provision might move to a different section number between documents. Inconsistencies like these are collected, each with its section references, under the heading "Watch items" in the summary of all contract changes. That summary is Mode 1 of amendment-history, a skill within the commercial-legal plugin of Anthropic's claude-for-legal repository.